Yusuf, a cloud administrator at a retail chain, needs to know whose identity an automated job takes on once it exchanges its outside credentials for Anthropic access.

The `target` block answers this. The `anthropic_federation_rule` data source in the Anthropic Terraform provider (public beta) reads a federation rule, which binds an external OIDC identity to Anthropic, and `target` says what that rule targets. The documentation advises checking `type` before reading the other fields. Tokens minted via a rule whose target `type` is `service_account` act as that service account. The nested `target.service_account` has two fields: `service_account_id`, the tagged ID of the service account to mint tokens for, and `service_account_name`, its display name at read time, which is ignored on writes.

```hcl
output "acts_as" {
  value = data.anthropic_federation_rule.store.target.service_account.service_account_id
}
```